At most two 720p streams can run at once in the Zoom Video SDK, so an app can track how many it has and fall back to 360p after that. A counter, `current720pCount`, is compared with `MAX_720P_STREAMS`, which equals 2, before `stream.attachVideo(userId, quality)` is called:

```javascript
if (current720pCount >= MAX_720P_STREAMS) {
  console.warn('Max 720p streams reached, using 360p');
  quality = VideoQuality.Video_360P;
} else {
  current720pCount++;
}
```

This logic, applied only to 720p requests, sits in `subscribeToVideo(userId, preferredQuality)` in the HD video resolution guide of the partner-built Zoom plugin for Claude.